**What a reviewer can't assume about the shell**

Judging a shell command usually depends on the state of the shell that will run it. In Claude Managed Agents (beta), that state may differ between the moment the agent proposes the command and the moment someone confirms it, if the session was created with async tools. That feature lets the agent's other work proceed while a call waits on you, and an approval holds back only the call it covers. Clients that confirm `bash` calls should be built for such changes.